Privacy.com is a plugin listed in the Claude marketplace at claude.com/marketplace/plugins/privacy. Its listing states its purpose in one line: "Manage virtual cards and track your spending patterns". The plugin makes both activities available directly from Claude, and the marketplace page offers an "Add to Claude" link for adding it.